`subagents` and `workflows` are the two sub-objects of the `multiagent` parameter accepted by `client.beta.agents.create` in Claude Managed Agents (beta). They sit next to `"type": "multiagent_20261001"`. The first one holds the roster, meaning the agents that the coordinator can delegate to, in its `predefined_agents` list. The second one controls dynamic workflows, whose runs handle work with many pieces. A Python SDK example that enables both:

```python
multiagent={
    "type": "multiagent_20261001",
    "subagents": {"type": "enabled", "predefined_agents": [{"type": "self"}]},
    "workflows": {"type": "enabled"},
}
```